**The `ofid_` reference in Claude connector errors**

The `ofid_` reference appears in the error when authentication fails for a Claude connector, the link between Claude and an outside service. A message to Support about that failure should include the newest `ofid_` reference, the connector name, and the time and timezone. The case is different when a connector is connected but one of its tools fails: no reference ID exists, so send Support the connector, the tool name, and the time it failed.